**Progress update, as defined for Claude Opus 5.6**

A progress update is text that Claude Opus 5.6 produces between tool calls and that runs longer than a sentence or two. Length is the dividing line. In a Messages API response, such text is delivered in a `thinking` block, and `thinking` blocks have no visible content by default, so the update is hidden along with the model's reasoning. Text between tool calls that falls under that length isn't a progress update and comes back in an ordinary `text` block.